**Introductory line for system messages on Claude Opus 5.6**

The introductory line is text that you add when a system message sent after tool results carries a decision or a handoff note. Moving Messages API code to Claude Opus 5.6 calls for it whichever model you are leaving, from Claude Opus 4.1 through Claude Opus 5.5 and from Claude Sonnet 5 through Claude Sonnet 5.6. The trigger has two parts: the content is a decision or a handoff note, and the system message comes after tool results.